Working in a large monorepo, Kwame accepted Claude Code's trust dialog once. Since then he has run `claude` in `services/billing`, switched branches all week, and opened a worktree without being asked again. When he moves into a vendored submodule, the trust doesn't carry over, and he suspects a bug.

All of this follows from how Claude Code stores workspace trust, the approval given in that dialog. In a git repository, the trust is keyed on the repository root. It applies when he runs `claude` anywhere in the repository, and the repository stays trusted when he switches branches. In a worktree of a standard clone, Claude Code uses the main checkout's root.

The exception is a git repository nested inside the trusted one, such as his submodule. The outer trust doesn't reach it, so Kwame reviews and trusts it separately.